This cURL command checks whether profile `uprof_01HV9Z` is linked to app `clid_01ABcDeFgHiJkLmNoPqRsTuV` in Claude Platform OAuth linked billing (beta):

```bash
curl "https://api.anthropic.com/v1/user_profiles/uprof_01HV9Z?oauth_app_id=clid_01ABcDeFgHiJkLmNoPqRsTuV" \
  -H "authorization: Bearer $ANTHROPIC_AUTH_TOKEN" \
  -H "anthropic-version: 2026-10-21" \
  -H "anthropic-beta: user-profiles-search-2026-08-30"
```

The bearer value comes from `ANTHROPIC_AUTH_TOKEN`, which holds the access token of the app's operator service account, obtained through Workload Identity Federation. Keep that variable confined to the place where you run cURL. The Anthropic SDK and CLI would pick it up and use it in place of federation.